**Q: What availability figure should I associate with Priority Tier on the Claude API? I'm writing up our reliability assumptions.**

Use 99.5 percent uptime, and record it as a target, since that is how Anthropic states it. Priority Tier aims for that level with prioritized computational resources. The Claude API puts Priority Tier requests ahead of all others, which helps minimize "server overloaded" errors even at peak times.

The figure belongs to Priority Tier specifically. The standard tier, which is the default service tier, offers best-effort availability. Your write-up should also note that traffic exceeding your committed capacity drops to the standard tier automatically, and that Priority Tier is open only to organizations with an existing capacity commitment.